**Q: I'm filling in our vendor inventory. For Claude Platform on AWS I wrote "AWS" under data processor, since we bought it on AWS Marketplace. Correct?**

That entry needs two lines. With Claude Platform on AWS, the data processor for inference inputs and outputs, meaning what you send to Claude and what Claude sends back, is Anthropic. AWS's share is billing and identity metadata, which it processes under the marketplace model.

The terms follow the same split for model usage: customers who use Claude through Claude Platform on AWS are subject to Anthropic's data use terms, published at https://www.anthropic.com/legal. Listing AWS as the inference data processor would be accurate for Claude in Amazon Bedrock, which is a different product.